**My RAG bot loves bullet points and tends to add extra explanation. If I copy the grading approach from the Claude Cookbook's retrieval augmented generation guide, should I expect it to lose points for not matching the reference wording?**

Judging by the run recorded in that guide (July 2, 2024), phrasing alone didn't cost points. The judge, Claude 3.5 Sonnet, marked a Generated Answer correct whenever it preserved the core substance of the reference Correct Answer. Different wording, different formatting and added detail were all accepted, on two conditions: nothing contradicted the reference, and no critical information was missing. One answer restated the reference as a bullet list and passed. Another added a code example and passed as well. A different judge model may draw these lines differently.